**SciSpace: Scholarly Search Inside Claude**

SciSpace is a plugin listed in the Claude marketplace. Its short description covers two activities: searching 280M+ research papers for literature reviews, and then building evidence tables with AI columns for methods, results, limitations and datasets. An evidence table sets studies out side by side so that they can be compared on the same attributes.

According to the marketplace listing, the collection that Claude reaches through SciSpace holds more than 280 million scholarly papers of three kinds: peer-reviewed journal articles, conference papers and preprints. The subject coverage spans medicine, biology, chemistry, engineering, computer science, physics, social sciences and the humanities. The plugin is intended for occasions when a person needs academic sources and citations rather than web pages.

A search can begin from either a topic or a research question. The listing calls the method question-aware semantic search and says that it returns relevant studies. Each study arrives with six pieces of information:

- title
- authors
- year
- citation count
- abstract
- a link to the original paper

These results appear as an interactive table in Claude.

Two tools are listed for the plugin, `search-papers` and `add-column`. Their names match the two activities in the short description, with the search for papers coming first and the addition of AI-generated columns to the results coming second.